**What `anthropic::json_schema::transform()` does to a schema**

`anthropic::json_schema::transform()` is a Claude Rust SDK function for raw JSON schemas used with structured outputs. It moves constraints that the API does not support into field descriptions. The schema passes through it before the request is sent. `minimum` is one such constraint, and it appears in this schema:

```rust
let schema = json!({
    "type": "object",
    "properties": { "seats": { "type": "integer", "minimum": 1 } },
    "required": ["seats"],
    "additionalProperties": false,
});
```

Unsupported features return a 400 error from the API. After the transform, the `minimum` constraint on `seats` is carried in that field's description.